**Forbidden on one endpoint after swapping keys**

**Q:** Mid-rotation. Most of our Claude Admin API calls work with the replacement key, but one returns 403. Bad paste?

**A:** Read the error message first. A `403 Forbidden` response can mean that the new Admin API key lacks a scope (a permission selected for the key) that the endpoint needs. When that is the cause, the message names the scopes the endpoint accepts, so you can compare them with the ones you selected.

For an Enterprise Admin API key created in claude.ai, a scope can't be added later, so create another key that has every scope your program needs. Keep the old key for now: it is deleted only after you've checked that the program's calls succeed with the new one.